Clearing only the first page of client scopes leaves two behind when Keycloak is being set up for workload authorization grants from a self-hosted Claude Managed Agents deployment. The list continues on a second page, where `roles` and `web-origins` must be removed too. The one existing scope that the deployment's client keeps is `basic`. A related switch sits in that client's dedicated scope and has to be off: **Full scope allowed**.